Code that reaches Claude Haiku 5.5 on Amazon Bedrock (bedrock-runtime) through Converse has no way to resume a stopped response with a resumption token, even though the model is on the supported list. Continuing a turn that way is the job of Resumable Messages, a Messages API beta, and bedrock-runtime offers it only through InvokeModel. Moving the call to InvokeModel meets that condition, though not in AWS GovCloud, which doesn't have the beta.